After a failed attempt to add a customer-managed encryption key (CMEK) on claude.ai, the details from that attempt come back when the dialog box reopens. Three actions finish the retry, in order: selecting the checkbox, clicking **Continue**, and clicking **Add**. The control that reopens the dialog box and begins this sequence is **Add key**.